Ordinary Claude API traffic is handled by model serving, safety classifiers and abuse-detection pipelines, and none of that handling is logged as a person looking at the content. Anthropic runs its automated safety systems in a secured pipeline without interactive human access, so they write no `anthropic_access` activity. There is one exception to their silence: when automated processing initiates preservation, a `cmek_preserve` record is generated. This split between human views and automation is how Access Transparency on Claude Platform defines its events.